Going from copilot to autonomous agent took three stages at Athena Intelligence, each tied to Claude models. End-to-end professional workflows, which the platform plans, executes, adapts and delivers, began with Sonnet 4.5 and Opus 4.5. The stage before came with Claude Sonnet 3.5, which removed the need for custom model training and made plain-English, multi-step workflows reliable. Earlier still, on Claude 3 models, Athena was useful for single tasks such as drafting summaries or querying data, but workflows with several steps broke down. Anthropic's case study on Athena gives this history.